**Q: I use a screen reader, and the borders and animations in Claude Code get in the way. I put an accessibility variable in my project's settings and nothing changed. What's the right approach?**

The variable is `CLAUDE_AX_SCREEN_READER`, and Claude Code ignores it in project and local settings. Set it in your shell instead:

```bash
export CLAUDE_AX_SCREEN_READER=1
claude
```

A value of `1` renders screen-reader friendly output: flat text without decorative borders or animations. A value of `0` forces screen-reader mode off, even when the `axScreenReader` setting is `true`. If you launch with the `--ax-screen-reader` flag, the flag takes precedence over the variable. Check your version as well, since the variable requires Claude Code v2.1.181 or later.